A protobuf-only collector rejected Claude Desktop's telemetry when the Claude apps gateway server ran a Claude Code version before v2.1.261, because the gateway's bootstrap response (the configuration Desktop fetches) always specified `http/json`. From v2.1.261, Claude Desktop sends `http/protobuf` unless told otherwise. All signals share a single encoding, so setting even one per-signal protocol variable to `http/json` switches them all. To choose JSON, set `OTEL_EXPORTER_OTLP_PROTOCOL` or one of its per-signal variants to `http/json` in the policy's `env`.